An inventory tool at a bicycle wholesaler returns sentences like "SKU B-204 has 37 units in Leeds," and the developer would rather give Claude the stock count as an exact field than as a number buried in prose. The Claude Agent SDK offers `structuredContent` for this. It is an optional JSON object on a custom tool's result, separate from the `content` array, and it carries raw values that Claude can read as fields instead of parsing them from a text string or image. A TypeScript `tool()` handler sets it directly:

```typescript
return {
  content: [{ type: "text", text: "SKU B-204 has 37 units in Leeds" }],
  structuredContent: { sku: "B-204", units: 37, warehouse: "Leeds" }
};
```

On a successful call, Claude receives this JSON in place of the text block. Python differs: its `@tool` decorator forwards only `content` and `is_error`, so it doesn't pass `structuredContent` through.